**The Channels tab: connecting for a single place**

The **Channels** tab, under **Claude's access** in **Organization settings > Claude Tag**, is the starting point for a connector that applies in just one Slack workspace or channel. Open that place's page, click **Add** under **Claude's access**, and select **Connector**. On the dialog's **Connectors** tab, choose the service under **Connect new**, or **Custom connector** if it isn't listed, and click **Continue**. Enter the credential from the service's dedicated account, the identity created for Claude, and click **Connect**.